The `ant__` prefix on a custom tool name limits how a Claude Managed Agents (beta) agent can be updated. While the agent has such a tool, the only `agents.update()` it accepts is one that sends `tools` containing no name starting with `ant__`. An update that merely enables dynamic workflows doesn't meet that condition. The tool has to be renamed or removed in the same update that turns workflows on, for example by changing `ant__lookup` to `lookup` in the `tools` being sent.